In self-hosted Claude Managed Agents, the name "dynamic workflows" refers to a beta feature for large tasks. The agent writes a script, the script starts many agents, and it then combines what those agents return. Your self-hosted server executes the script in the background, and each such execution is called a workflow run. As an example, an agent asked to review hundreds of documents might write a script that starts a separate agent for every document.